**Is the conversation log stored in the container?**

*I assumed history lived on the sandbox disk alongside the agent's files, so wiping files would wipe it. True?*

That assumption is wrong. Claude Managed Agents (beta) keeps session history outside the sandbox by design, on Anthropic's servers. Sessions are stateful resources, and their history and transcripts stay there until you delete the session. Removing files inside the sandbox is not the same as deleting the session.

Three things limit session history: the API keys for the workspace, the Developer and Admin roles in the Claude Console, and session deletion. To control access, look at the keys and roles. To remove a transcript, delete its session.